A typo fix in one function description seemed harmless, yet the music-festival info bot's next request reused nothing it had saved. A day earlier, replacing the stage schedule had cost far less. The developer wants to know why.

The bot calls `claude-opus-5-6` through the Messages API with prompt caching and four cache breakpoints, each a `"cache_control": {"type": "ephemeral"}` field. They close four segments in order: tools, instructions, schedule documents and conversation.

With multiple breakpoints, a change at any breakpoint invalidates that segment and everything after it, whereas earlier cached segments remain valid. The function description sits in the first segment, so editing it invalidated the tools along with the instructions, schedule and conversation behind them. The schedule sits in the third segment, so replacing it invalidated the schedule and the conversation while the tools and instructions stayed valid.